Why would an advisor call be refused in a fresh Claude Messages API request that has made no such call yet? Sending back only `tool_result` blocks, or picking up after `pause_turn`, continues the existing turn, and consultations between executor and advisor models from its previous requests still count. That whole-turn accounting is how `max_uses` works on the beta advisor tool (type `advisor_20260301`). Resumption tokens from the Resumable Messages beta are the exception: there each request gets its own `max_uses` limit, and the full turn can go past that number.